**Coverage of Managed Agents streaming previews**

Streaming previews in Claude Managed Agents, the early events interleaved with the buffered event log, cover two event types on the session's primary thread: `agent.message`, as text deltas, and `agent.thinking`, for the start only. Tool calls and subagent threads arrive as buffered events. In Anthropic's road trip planner quickstart, where a reviewer agent runs in its own thread of the session, the reviewer's critique therefore lands whole and not token by token.